A setting from a later release stops an older self-hosted Claude Managed Agents server from starting, which is why rollbacks use the pre-upgrade configuration. On Kubernetes, the top directory of the old release's archive should receive the old server values file along with every old sandbox values file. Before that, copy the new release's values files somewhere safe, since running the upgrade again replaces their contents.